# Worked Example: A skill-creator Session in Cowork

Suppose a user in Cowork says, "I want to make a skill for X," and Claude follows skill-creator, a skill from Anthropic's claude-plugins-official GitHub repository for creating and improving skills. The session below traces what the skill instructs Claude to do.

**Planning.** If Claude has a TodoList, it adds the steps of the skill's core loop so that none is forgotten. Because this is Cowork, the skill asks for one particular item: "Create evals JSON and run `eval-viewer/generate_review.py` so human can review test cases".

**First pass.** Claude works out what the skill is about and writes a draft. It then runs claude-with-access-to-the-skill, meaning Claude with the draft skill available, on test prompts.

**Evaluation.** This stage is done with the user. Claude creates benchmark.json and runs `eval-viewer/generate_review.py` so the user can review the outputs. Cowork has no browser or display, so the skill says to use `--static <output_path>`, which writes a standalone HTML file instead of starting a server. Claude also runs quantitative evals. When it needs a grader subagent (a helper agent it spawns), it reads `agents/grader.md`, the file on how to evaluate assertions against outputs.

**Later passes.** Claude edits the skill, reruns the test prompts and evaluates again. The loop ends when both Claude and the user are satisfied.

**Delivery.** Claude packages the final skill and returns it to the user. Packaging works in Cowork, since `package_skill.py` needs only Python and a filesystem.